`working_directory` is an optional body parameter of Create Session (Amazon Bedrock), the beta Claude Managed Agents endpoint `POST /anthropic/v1/sessions`. It sets the absolute path in the sandbox where the session's built-in tools start. The value may have up to 1024 printable ASCII characters and must not contain a ".." segment. The default is `/mnt/workspace`; null and an empty string select that default too.

```json
"working_directory": "/mnt/workspace/project"
```